A developer building a code-review bot wants to try a pre-release capability, which means adding one extra header to requests. Before shipping, he drafts a ticket asking the cloud team for new permissions, and he cannot find an action name to put in it.

The ticket is unnecessary. On Claude Platform on AWS, each IAM action in the `aws-external-anthropic` namespace also authorizes requests that use the `anthropic-beta` header. Beta variants of a route have no separate IAM action.

The bot's role already holds `aws-external-anthropic:CreateInference`, which authorizes `POST /v1/messages`. That same grant covers the request with or without `anthropic-beta`. A policy change is needed only if the bot begins calling a route mapped to another action, such as `POST /v1/files`, which requires `CreateFile`.